**Briefing: Anthropic's internal use of Claude Tag in Slack**

Anthropic published an on-demand webinar titled "How Anthropic works with Claude Tag in Slack". Claude Tag is Claude as it appears inside Slack, where it is addressed as @Claude. The session is led by the people who built Claude Tag and who use it, and they show how they work with it, down to the channels it lives in and the prompts they use.

*How long and how much.* On the webinar page, Anthropic stated that it had run on @Claude in Slack for the past year. The company also gave a figure for engineering output: @Claude was opening roughly 65% of Anthropic's pull requests. A pull request is a proposed code change submitted for review before it is merged. The 65% figure is Anthropic's own approximate number, describing the company's situation when the webinar page was written.

*Where it sat.* Anthropic reported that @Claude's presence was not limited to engineering. According to the company, it sat in Slack channels across four areas:

- engineering
- GTM (go-to-market)
- support
- data science

*Who presents.* The featured speakers are Cat Wu, Head of Product for Claude Code at Anthropic, and Alexander Bricken, a Member of Technical Staff at Anthropic. Because the webinar is offered on demand, it can be watched as a recording rather than at a scheduled time.